# Anatomy of a Rust MCP server built on `rmcp`

A Model Context Protocol (MCP) server can offer tools, which are functions that an LLM can call with user approval. The Rust weather server from the MCP tutorial for revision 2026-07-28 uses the `rmcp` crate and has three parts: the tools, the handler and the entry point.

**Tools.** The tools are methods in an `impl` block of a `Weather` struct. Placing `#[tool_router]` on that block generates the routing logic automatically, and `#[tool]` marks each method that is a tool. The attribute holds the description and the output schema, the input arrives wrapped in `Parameters<...>`, and the return type is `Result<CallToolResult, ErrorData>`. Below, `Forecast` is the struct describing the structured output and `MCPForecastRequest` is the struct describing the input.

```rust
#[tool_router(router = tool_router)]
impl Weather {
    fn new() -> Self {
        Self { tool_router: Self::tool_router() }
    }

    #[tool(
        description = "Get weather forecast for a location.",
        output_schema = schema_for_output::<Forecast>()
    )]
    async fn get_forecast(
        &self,
        Parameters(MCPForecastRequest { latitude, longitude }): Parameters<MCPForecastRequest>,
    ) -> Result<CallToolResult, ErrorData> {
        // tool body
    }
}
```

**Handler.** The `ServerHandler` trait is where the server declares its name, version and capabilities. Its `get_info` method returns a `ServerConfig`:

```rust
#[tool_handler(router = self.tool_router)]
impl ServerHandler for Weather {
    fn get_info(&self) -> ServerConfig {
        let mut info = ServerConfig::default();
        info.server_info = Implementation::new("weather", "1.0.0");
        info.capabilities = ServerCapabilities::builder().enable_tools().build();
        info
    }
}
```

**Entry point.** The `main` function serves a new `Weather` value over the stdio transport and then waits on the service:

```rust
#[tokio::main]
async fn main() -> Result<()> {
    let service = Weather::new().serve(stdio()).await?;
    service.waiting().await?;
    Ok(())
}
```